`traces.endpoint_url` on a Claude API telemetry destination is the full URL of an OpenTelemetry collector's traces endpoint, meant for collectors that use a path other than `/v1/traces`. The API posts to this URL exactly as written and adds nothing. The rules for the destination's base `endpoint_url` apply (`https`, a hostname, port 443 if given, no query string, fragment or credentials), except that any path is allowed. Its scheme, host and port must match the base URL, and the limit is 2,048 characters.

```json
{
  "endpoint_url": "https://gateway.example.com",
  "traces": { "endpoint_url": "https://gateway.example.com/custom/traces" }
}
```